**Q: How does Claude wrap up after the weekly growth briefing? Does it suggest what to run next?**

Under the marketing-monday skill in Anthropic's Small Business plugin, Claude ends with one line covering the week's headline and the three actions. It then offers the single most relevant next step with its exact trigger phrase, usually "win back quiet customers" (`/reactivate`) when the list of customers who have gone quiet is worth working. It may add at most two more offers drawn from the table of the plugin's router, which matches plain-English requests to skills. Examples are "what should I promote?" (`content-strategy`) and "who should I call?" (`lead-triage`). Three offers is the maximum, and anything the owner already declined in that session is never offered again.